A freshly installed IP Counsel plugin (ip-legal, from Anthropic's anthropics/claude-for-legal repository on GitHub) has no completed record of how the lawyer's intellectual property practice operates. One skill fills that gap by questioning the lawyer and saving what it learns as a practice profile. That skill is `cold-start-interview`, and according to its own description no other skill in the plugin should run on a fresh install.